**Can I delete my pagination helper for batch listings?**

*Years of REST work taught me to wrap every list call in my own next-page loop. Should I write one for Claude's Message Batches in Python too?*

You can skip it. The list endpoint of the Message Batches API does return paginated results, so your instinct about the endpoint is right. The SDK handles that part, though: it fetches additional pages as your code needs them. In the Python SDK an ordinary `for` loop is enough to go through the Message Batches in your Workspace:

```python
import anthropic

client = anthropic.Anthropic()

# Automatically fetches more pages as needed.
for message_batch in client.messages.batches.list(limit=20):
    print(message_batch)
```

The loop keeps yielding batches across page boundaries with no paging code from you.